**Q: Am I right that the Zoom plugin's token broker sets its cache lifetime 90 seconds shorter than the token's own lifetime?**

Yes, with a floor of 60 seconds. After a refresh, the `TokenBroker` example in the Zoom plugin's distributed meeting fallback reference (anthropics/knowledge-work-plugins) stores the token like this:

```ts
const fresh = await this.fetchToken();
const value = {
  accessToken: fresh.access_token,
  expiresAtMs: Date.now() + fresh.expires_in * 1000,
};
await this.cache.put('zoom:s2s-token', value, Math.max(60, fresh.expires_in - 90));
```

The cached value has two fields: `accessToken`, and `expiresAtMs`, which is the current time plus `expires_in * 1000`. The third argument to `put` is the cache time to live in seconds. It equals the token lifetime minus 90 seconds but never drops under 60, so an `expires_in` of 120 would give a TTL of 60 rather than 30.